From round MIN_ROUNDS on, the judge in the math-proof plugin's siege skill may conclude whenever the material in hand fully establishes the [GOAL] claim. There is one exception: a complete written proof certified by fewer than two verify queries (workers' step-by-step checks) still gets one audit wave before the conclusion. In the step that composes those verify queries, the round's ledger block must already record the goal as settled, with nothing between the status word and the tag:

```
PROVED: [GOAL] …
REFUTED: [GOAL] …
```